**The environment I'm switching to is a perfectly ordinary one, yet the Claude Tag API answers `runner_pool_restricted`. Bug?**

No. That `400` from the Claude Tag API (beta, Claude Enterprise organizations only) covers leaving a restricted runner pool as well as joining one. The message tells you which case you hit. "Place" means a channel or workspace:

```text
settings.environment_id: this place runs on a restricted runner pool, which an organization owner changes in claude.ai
```

That one appears when the place already runs on a restricted pool and your request would take it off. The other appears when the value you sent is itself restricted:

```text
settings.environment_id: names a restricted runner pool, which an organization owner chooses in claude.ai
```

For either direction, ask an organization owner to make the change in claude.ai.